Turning off idle cleanup is part of every rollback of self-hosted Claude Managed Agents, and it has a storage cost. Idle cleanup is the feature that deletes a session's `/workspace` files after the session has been idle for a set time. While it is off, no idle limit removes those files, so idle sessions hold on to them. Monitor the deployment's disk space for the whole period until the limit is put back.